**Finding the right trade-off by testing**

How much intelligence a task needs, and how much latency and cost it can bear, is best settled with your own evals. On Claude Fable 5.1, run them first at the default and then at each alternative, and compare the outcomes. This procedure applies both when you are unsure what to run and when a simple task is slower or pricier than it should be. The control being varied is effort, with levels `low`, `medium`, `high` (default), `xhigh`, and `max`.